Short on time, a tech lead named Greta asks why she must copy each scheduled job into the team chat herself, and how she would alter one later.

The `oncall-setup` skill in Anthropic's oncall-kit makes this step human on purpose. In Phase 4 (Install), Claude generates the routine messages, but a human pastes each one into the Slack channel. Routines belong to the channel and its members, and the skill tells Claude, "you don't install standing work for a team without them seeing exactly what it says". At the final gate, Claude confirms each installed routine by listing the channel's standing work back. It also reminds the team of two paths for changes. To change when or where a routine runs, Greta edits it in-channel. To change how it works or its policy, she opens a PR against the repo. Setup is then complete.